**Questions before starting AI Fluency for Scientists (beta)**

*I have never used an AI tool. Can I take this Claude Academy course?*
Yes. AI Fluency for Scientists (beta) asks for no AI experience.

*I do clinical work rather than bench research. Is it aimed at me?*
It is. The course is written for working scientists in the life sciences, and that includes clinical, computational and bench scientists alike.

*Will I mostly be reading or watching?*
Most of the lessons are hands-on exercises that you carry out in Claude.

*How long a stretch of time does one lesson need?*
The shortest lessons take 2 minutes and the longest take 7.

*Does the course help me decide what to share with an AI?*
It does, in the part called "Lay the groundwork." There you develop a plan before giving an AI your work. The plan has two components: how you will collaborate with the AI, and what data you feel comfortable sharing with it.

*What do I have once "Lay the groundwork" is finished?*
You have two results. One is an understanding of the different approaches available for collaborating with AI. The other is a set of rules for what you want to share. Since the plan is built around the data that you are comfortable sharing, the rules reflect your own choices about your own work.